Blank lines fill the debug log of a freight quote estimator where Claude's reasoning should be. The Java developer wants to see why Claude Opus 5.6 picked one carrier over another, but the reasoning text read from each reply is an empty string.

Nothing is broken. In the Claude API, the thinking display setting defaults to omitted on Fable 5, 5.1 and 5.2, Mythos 5, 5.1 and 5.2, Opus 4.7 and later, and Sonnet 5 and later. Omitted means that the thinking text is empty. Getting text is an opt-in, made in the Java SDK by setting `display` to `SUMMARIZED` on the adaptive thinking configuration:

```java
MessageCreateParams params = MessageCreateParams.builder()
    .model("claude-opus-5-6")
    .maxTokens(16000L)
    .thinking(ThinkingConfigAdaptive.builder()
        .display(ThinkingConfigAdaptive.Display.SUMMARIZED)
        .build())
    .addUserMessage("Which of these two carriers suits a 300 kg pallet?")
    .build();
```

The log then reads the text with `block.thinking().ifPresent(t -> System.out.println(t.thinking()))`.